**How do I get the Swift LSP plugin working in Claude Code, and is there a server I have to start by hand?**

There is nothing to start manually. The Swift LSP listing in the Claude plugin marketplace gives two steps for using the plugin:

1. Install Swift on your system. On macOS it comes via Xcode, and on Linux you get it from swift.org.
2. Open any Swift project.

From there, SourceKit-LSP, the Apple language server that Swift LSP integrates with Claude Code, activates automatically when you work with `.swift` files and provides code assistance as you develop. Because SourceKit-LSP is bundled with the Swift toolchain, installing Swift in the first step also supplies the language server.